A studio producer who tracks every project's spending is nervous about handing a long video job to software that keeps generating and revising on its own. She asks what stops it from draining the account.

Magnific Agent, the Claude-based agent from the AI creative platform Magnific, has controls at two points. Before any credits are spent, it shows approval and cost cards. During long runs, spending limits and hard-stop guards keep the work inside budget.

These controls apply to an agent that takes many steps per request. For a brand's launch video, it plans the steps, chooses generation models, calls Magnific's image, video, audio and upscaling tools, reviews the results and iterates. The producer would see the approval and cost cards first, and the limits and guards would cover the run that follows.